**The Allow/Deny gate in the assistant-ui quickstart**

The Allow/Deny gate is an inline control in the assistant-ui quickstart for Claude Managed Agents (beta). Each bash command renders the gate in the chat before the command runs. The quickstart is a spreadsheet analyst built from assistant-ui primitives, and its tools run in a sandbox under a managed session, the running agent instance on the server side. Its code is in the `anthropics/claude-quickstarts` GitHub repository under `managed-agents/assistant-ui`.